**Q: Our Campaign Manager numbers, web analytics and CRM disagree on LinkedIn conversions. My understanding is that the Automations.app LinkedIn Ads Optimizer has a skill aimed at exactly this. Correct?**

Correct. The skill is `linkedin-ads-attribution`, part of the LinkedIn Ads Optimizer – Automations.app plugin in the Claude marketplace. Automations.app describes it as reconciling LinkedIn Campaign Manager with web analytics and CRM (customer relationship management). The description names four topics that the reconciliation covers: click/view windows, campaign categories, conversion deduplication and maturity. As one of the plugin's 12 skills that the listing calls evidence-first and read-only, it does this work without writing to the LinkedIn account or uploading anything.